# Worked example: from a chat list entry to its content

A reviewer at a Claude Enterprise organization is building an eDiscovery (electronic discovery) export with the Compliance API. List chats, `GET https://api.anthropic.com/v1/compliance/apps/chats`, returns this entry in its `data` array:

```json
{
  "id": "claude_chat_01H5CWunD7RpVJ5bHa8RCkja",
  "name": "Product Requirements Discussion",
  "created_at": "2026-04-10T08:09:10Z",
  "updated_at": "2026-04-10T09:10:11Z",
  "deleted_at": null,
  "href": "https://claude.ai/chat/abcdef01-2345-6789-abcd-ef0123456789",
  "model": "claude-opus-5-6",
  "organization_uuid": "91012d09-e48b-438e-a489-1bebfd8fa6f9",
  "project_id": null,
  "user": {
    "id": "user_01WxYzAbCdEfGhJkMnPqRsTu",
    "email_address": "user@example.com"
  },
  "tags": {
    "cost_code": "CC-4410"
  }
}
```

Every field is metadata. Because `deleted_at` is null, the reviewer takes the second step and calls Get chat messages with the `id`:

```bash
curl --fail-with-body -sS \
  "https://api.anthropic.com/v1/compliance/apps/chats/claude_chat_01H5CWunD7RpVJ5bHa8RCkja/messages" \
  -H "x-api-key: $ANTHROPIC_COMPLIANCE_ACCESS_KEY" \
  -H "anthropic-version: 2026-10-21"
```

That call supplies the chat content, attached files, and inline artifacts, the structured documents that Claude generates within a chat.

Suppose the chat took place in the unified Claude experience and continued in a session in the cloud. The endpoints still return it as a single chat. The work that Claude did in the session sits in each message's `content`: a `tool_use` block holds the tool's `name` and `input`, and a `tool_result` block holds the output. The reviewer pairs a result with its call through `tool_use_id`. A `tool_result` block may also contain connector text kept in a file.

Retrieval depends on the chat still being retained. The organization's retention policy sets how long content lasts, and a chat that has been hard-deleted, either through the Compliance API or after the retention window expires, is no longer retrievable.